**We run Claude through cloud providers as well as directly. Is token counting a Claude API-only thing, or still in beta somewhere?**

Token counting, which measures a message's tokens before you send it, has stable status and is available beyond the Claude API. On the Claude API itself, all active Claude models support it.

The platforms where it is stable are the Claude API, Amazon Bedrock, Amazon Bedrock (bedrock-runtime), Claude Platform on AWS, Claude Models on Google Cloud in both the Anthropic managed and Google managed variants, and Microsoft Foundry. On bedrock-runtime, counting goes through Amazon Bedrock's `CountTokens` API.